When one colleague writes the AWS KMS key policy and another adds the key in Claude, the second person can still confirm that the policy names the right Anthropic organization. Open the policy and look at the value under `kms:EncryptionContext:anthropic:org_uuid`. It should contain the ID displayed while adding a customer-managed encryption key (CMEK), and the check comes before submitting the key ARN. Claude Platform and Claude Enterprise both label that value **Organization ID for the key policy**.